`subscriptions/listen`, the request that opens a long-lived server-to-client notification stream, takes the place of two earlier mechanisms in the Model Context Protocol (MCP) specification version 2026-07-28. The first is the former `resources/subscribe` RPC. The second is the HTTP GET endpoint. A client written for version 2026-07-28 sends `subscriptions/listen` where it would formerly have relied on either of them.